`inMainClient` and `inMeeting` are the running contexts of the two instances that a Zoom App can run simultaneously, according to the zoom-apps-sdk skill of the Zoom plugin in Anthropic's knowledge-work-plugins repository. The `inMainClient` context belongs to the main client instance, which is used for settings and dashboards. The `inMeeting` context belongs to the meeting instance, which is used for in-meeting features. Data passes between them through `connect()` and `postMessage()`.